`PATH` plays no part in how the `bash` tool of a self-hosted Claude Managed Agents (beta) worker finds its shell. The tool runs `/bin/bash` directly, so the host, which must be Linux or macOS, needs the binary at that exact path. The requirement covers all workers, whether you use the `ant` CLI or an SDK. On a macOS host, `/bin/bash` is the system Bash 3.2.